The developer of a warehouse assistant has two custom tools. One checks the stock of an item and returns in two seconds. The other submits a route-planning job to a separate system and takes ten minutes. She wonders whether both should report their results later.

Only the route planner is a good fit for async tools on the Claude Messages API. The feature is meant for custom tools that take minutes, such as a test run, a build, or a job on another system. The application answers such a call with a `tool_result` block whose `status` is `"running"` and delivers the outcome afterward.

The stock check should keep an ordinary result. Sending a result later usually costs another request and a response, so for a tool that returns in seconds the ordinary way is simpler.